The Claude Academy connector is anonymous: it uses no account, sign-in, or token, doesn't know who the user is, and doesn't see the conversation. It receives only the search words or page path that Claude sends for a tool call. Server logs record the tool called, the filter values, the Academy page read, the result count or an error code, and the MCP client's reported name and version. They never record the search text or the user's identity. Where search ranks by meaning, one of Anthropic's service providers also processes the search words.